"We're nearly half the price of the old model now," an engineer on a chess-annotation tool tells her team, pointing at the cheapest run from the round that chose their new Claude API configuration. That run probably flatters the result, because it sits at the favorable end of a spread. In one measured migration on a frontier-hard eval, the single cheapest selection pass read -48% against the old-model baseline, while the mean of fresh runs on the same configuration came to -43%, five points less. She should rerun the winner fresh several times, as a confirm whose terms were set beforehand, and quote the mean. Both measured figures came from the eval harness's own token ledger and describe that one program, so her own eval has to supply her number.